**Q: Zoom plugin, Video SDK Linux cloud recording note: when does it apply?**

Use it when a person asks for "recording" but what they really need is media output or export behavior in a Zoom Video SDK session. The note, "Cloud Recording (Video SDK vs Meetings)", is the file `partner-built/zoom-plugin/skills/video-sdk/linux/examples/cloud-recording.md` in Anthropic's knowledge-work-plugins GitHub repository. It belongs to the Zoom plugin, a Claude plugin for planning, building and debugging Zoom integrations.

Its instruction is to clarify two points with customers. First, Meeting product settings and REST APIs are what manage Meeting cloud recordings. Second, a Video SDK session follows a different lifecycle, and some requests phrased as "recording" actually mean "I want media output".